# Briefing for support leads: keeping a knowledge base current

**Subject:** the upkeep rules in the `/kb-article` skill, part of the customer-support plugin in Anthropic's knowledge-work-plugins repository.

**Recurring audits.** The skill sets four checks on a monthly or quarterly cycle. Each month, a stale content check flags any article that has not been updated in 6+ months, and an analytics review finds articles with low helpfulness ratings or high bounce rates. Each quarter, the support team reviews top-traffic articles in an accuracy audit, and a gap analysis identifies the top ticket topics that lack a knowledge base article.

**Revising what exists.** According to the skill, an update is the right move in four cases: a product change has left the steps in need of refreshing, a mostly correct article is missing a detail, feedback shows customers confused by one section, or a better workaround or solution has turned up.

**Writing something new.** A fresh article is called for when a new feature or product area needs documentation or when a resolved ticket shows that nothing covers the topic. The same applies when one article spans too many topics and should be split, or when another audience needs the information explained differently.

**Known issue articles.** These document a known bug or limitation, and the skill tells writers to keep their status current, saying that "nothing erodes trust faster than a stale known issue article". When the fix ships, the article gets an update and is marked as resolved. It should then remain live for 30 days, because customers may still be searching for the old symptoms.